To ask Claude Opus 5.6 for a conversation summary without blocking the next turn, a Python program can rely on the language's own concurrency tools. It hands the SDK call to a worker thread, passes `history.copy()` as the messages, and saves the current length for the later swap.

```python
from concurrent.futures import ThreadPoolExecutor
import anthropic

client = anthropic.Anthropic()
executor = ThreadPoolExecutor(max_workers=1)

sent = len(history)
pending = executor.submit(
    client.beta.messages.create,
    model="claude-opus-5-6", max_tokens=16000, system=SYSTEM,
    betas=["compact-2026-09-04"], messages=history.copy(),
    compaction={"type": "summarize"},
)
```

`history` and `SYSTEM` are the conversation's messages and system prompt. Submitting this way and continuing immediately is how background compaction (beta) starts.